**Why a running MCP App server shows no interface**

A developer who starts the server for an MCP App, an interactive UI built on the Model Context Protocol, gets an endpoint such as `http://localhost:3001/mcp` and nothing to look at yet. The server registers the tool and serves the UI resource, while rendering is done elsewhere. The missing piece is an MCP host with MCP Apps support, for example basic-host from the `ext-apps` repository, Claude Desktop, or Claude (web).